**Content Moderation as a Policy-Enforcement Problem**

Anthropic's claude-cookbooks repository on GitHub includes a guide titled "Content policy enforcement with Claude," found in `capabilities/content_moderation/`. Its aim is to turn a written content policy into rules that a program can enforce. Readers begin with `guide.ipynb`, a notebook that is fully executed, so its outputs can be read without running anything.

The cookbook defines content moderation as checking content against a written policy before it goes out and then choosing one of three outcomes: publish it, reject it, or send it to a human reviewer. The two inputs to this process differ sharply. The policy is a plain-English document written by a policy, legal or brand team. The content comes from many directions, such as user comments, seller listings, advertiser creatives and campaigns drafted by a company's own marketing team, and it arrives continuously, often at volumes no human team can keep up with.

Three constraints shape any such review, according to the cookbook. The first is consistency: two identical submissions can't get different answers. The second is explainability, since submitters appeal rejections and regulators ask about them. The third is safe change, because the policy keeps moving when a new state regulation or a new category of scam appears, and the enforcement has to move with it.

The cookbook's design splits the work into authoring and runtime. During authoring, policy prose is compiled into a validated, versioned ruleset. At runtime, typed fields are extracted from each submission, and a pure-function rule engine produces the verdict. Claude runs in exactly two places, the compiler and the extractor, and neither of them decides the verdict.